**Q: What's actually in a Claude Enterprise MCP tunnel release? I need an inventory of what to pull and check.**

Anthropic's release workflow signs three artifacts: the Helm chart, the proxy image `tunnel-gateway`, and the `tunnel-client` image.

```text
us-docker.pkg.dev/anthropic-public-registry/charts/tunnel@<chart-digest>
us-docker.pkg.dev/anthropic-public-registry/images/tunnel-gateway@<gateway-digest>
us-docker.pkg.dev/anthropic-public-registry/images/tunnel-client@<client-digest>
```

Replace each placeholder with a digest from the MCP tunnel releases page. Every digest starts with `sha256:`.

Docker, Helm, and Argo CD don't check these signatures, so the check is yours to run with cosign 3 or later before each install or upgrade. A Docker Compose deployment verifies all three, chart included, and goes ahead only when all three pass.